**Q: I've been using Claude for a while and I'd like to see what personal information Anthropic has tied to my account. I assumed the Claude Help Center would walk me through it step by step. Where do I actually look?**

Go to Anthropic's Privacy Center. The Claude Help Center does have an article on this exact question, titled "How can I access the personal information that Anthropic has on my account?" and dated March 16, 2026. It is filed under Team and Enterprise plans, in the Security and compliance collection. That article contains no steps of its own, though. It only refers readers to the Privacy Center for more information, so Anthropic's Privacy Center is the place to learn how to access the personal information held on your Claude account.